Fallback credit is in beta on select Claude models through the Messages API, and Managed Agents doesn't offer it. It lowers the cost of a retry after a refusal, and you need it only when you write that retry yourself. Send the `fallback-credit-2026-07-01` beta on both requests and pass the refusal's `fallback_credit_token` on the retry. In this Python SDK retry, `messages` and `token` come from a refused Claude Opus 5.5 request:

```python
client = anthropic.Anthropic()
response = client.beta.messages.create(
    model="claude-opus-4-8",
    max_tokens=1024,
    cache_control={"type": "ephemeral"},
    messages=messages,
    fallback_credit_token=token,
    betas=["fallback-credit-2026-07-01"],
)
```